**One Terraform apply or several?**

*Experienced with Terraform. For the Claude apps gateway reference on Google Cloud, can I do a single apply and be finished?*

No, it takes three stages. The `terraform/` directory in `examples/gateway/gcp` of the `anthropics/claude-code` GitHub repository describes a greenfield Cloud Run deploy of Claude apps gateway, and the order is:

1. Run a targeted apply that creates the Artifact Registry repo, which holds the gateway image.
2. Build the gateway image and push it to that repo.
3. Run a full apply.

The Terraform expresses the same Cloud Run deployment as the `setup.sh` provisioner beside it, and it doesn't automate the GKE track. It is provided as a working example, not a supported production artifact, so review it and adapt it to your environment first.